A legal operations manager gets two requests on the same morning. Finance wants the filing data as a flat file, and her team lead wants a short list of upcoming filings posted in Slack.

Both come from the export mode of the entity-compliance skill, in the corporate-legal plugin of Anthropic's claude-for-legal repository:

```
/corporate-legal:entity-compliance --export [--format csv|table]
```

The command produces a flat export of the compliance tracker, suitable for sharing with finance, legal ops or an outside registered agent. CSV is the default, so `--export` alone serves the finance request.

For Slack she adds `--format table`, which produces a markdown table suitable for pasting into a report or Slack message. The table shows only the next 90 days of filings, so a filing due further out does not appear in it.